After a company reorganization, Sofia updated the required sign-in organization for Claude Code in the claude.ai admin console. Developers' laptops still enforce the old organization, although console settings normally outrank everything on the machine.

Login keys follow a different rule. On a machine with an MDM policy or a managed settings file, Claude Code takes the login keys from that policy or file, even for a key that remote settings also set. Settings from the claude.ai admin console are remote settings, so an old `forceLoginOrgUUID` in the laptops' `managed-settings.json` beats her new console value.

Sofia should set login keys such as `forceLoginOrgUUID` in the MDM policy or file. On her macOS fleet the file is `/Library/Application Support/ClaudeCode/managed-settings.json`. Until every client runs Claude Code v2.1.299 or later, she should keep `forceLoginOrgUUID` set in server-managed settings from claude.ai as well.